**Q: My pull request to anthropic-sdk-go adds a small exported option that I didn't mention in the description. The feature is switched off by default anyway. Will review care?**

Yes. The review instructions in `REVIEW.md` for the Anthropic SDK for Go say to report as Important any new public name, parameter or option that the PR description does not list, so add yours to the description. The off switch gets attention too: a behavior change that still applies with the PR's feature switched off is also reported as Important. A third item on the same list is a violation of the repository's `CLAUDE.md` file, and in that case the reviewer is told to quote the rule that was broken.